Sessions and scheduled runs already in progress can keep the network access they had, since a Claude Enterprise organization's switch to the unified HIPAA configuration doesn't halt them. This also applies to ones that began just after the configuration was applied. Owners should let one hour pass following the switch before enabling any cloud feature.